**What actually moves to my servers if I pick a self-hosted environment in Claude Managed Agents? Do I run the whole agent?**

No, only the tools. When a Managed Agents environment has `config.type: "self_hosted"`, the agent loop remains on Anthropic's orchestration layer. Tool execution is the part that relocates: bash commands, file operations and code all run inside a container on infrastructure you control. As a result, filesystem contents and the sandbox's outgoing network traffic never leave your environment.

The alternative is `config.type: "cloud"`, where Anthropic runs the container for you. One exception applies to both types: the `web_search` and `web_fetch` tools always run on Anthropic's servers. Tool inputs and outputs are also still sent to Anthropic so the model can read the results.